The operator of a customer-support chatbot product, sold to retailers, wants a log showing when people at Anthropic accessed the product's data. The developer wonders whether such a log exists and whether it can be switched off again after a trial.

Access Transparency is that log: a Compliance API record of access to your data by Anthropic personnel, for everything that Access Transparency covers. For a platform offering Enterprise Frontier Safeguards (EFS) to its customers, it turns on one workspace at a time, within the organization that carries the customers' traffic, and it turns on permanently. The developer should plan on it staying on for any workspace where it starts.

These rules hold on Claude Platform, Claude Platform on AWS, and Claude Models on Google Cloud (Anthropic managed). Where they differ from the general Access Transparency rules, the rules for platforms offering EFS take precedence.